A product photo shared early in a chat may sit behind a signed link that the application renews the next day, when the user returns. Sending the renewed link in place of the old one keeps the earlier thinking blocks valid on the Claude API, provided it delivers byte-for-byte the same file. Documents work the same way as images here. Under preserved thinking, a rotated or re-signed URL serving identical bytes passes the prefix check, the test for changes ahead of a replayed thinking block.